"Shouldn't this be a real web address?" A graduate student who manages her lab's tasks in Asana pauses at the redirect field while creating an OAuth app for Claude Code. The instructions tell her to enter an address that points at her own laptop, and it looks to her like a mistake.

The `/asana-setup` command in the Asana plugin for Claude Code says that `localhost` is correct. Claude Code is a local client: it runs on her machine and catches the OAuth callback there, receiving the authorization code on a local listener. The Redirect URL that she registers under **OAuth** in the Asana developer console is therefore exactly this:

```
http://localhost:8080/callback
```

Its port, 8080, has to match the `--callback-port` value that she passes to `claude mcp add` when adding Asana's V2 MCP server.